**Two conditions for setting `speed` to `"fast"`**

Giving `speed` (`Speed` in C# and Go) the value `"fast"` is how an agent in self-hosted Claude Managed Agents requests fast mode. Omit the field unless two things hold. First, your server must accept fast mode for the model; if not, saving the agent fails with `fast speed not supported for model`. Second, your inference provider must serve that model in fast mode; if not, the save goes through, but the agent's turns can fail.